The Defense.com Threat Analysis plugin, which connects Claude to a Defense.com portal, supports 200+ source type aliases, according to its Claude marketplace listing. An alias is an alternative name for a source type, one of the criteria by which threats can be filtered. The listing says these aliases serve natural language queries, and it gives two examples: "show me pentest findings" and "get m365 threats".